**Q: Claude Code keeps telling me it's finished, and then I find something broken an hour later. I feel like I'm babysitting it. What am I missing?**

Most likely Claude has no check to run. Claude stops when the work looks done, and without something that tells it whether the work really is done, appearance is all it has to go on. That makes you the test suite, and each mistake sits there until you happen to notice it.

Give Claude something it can run that comes back pass or fail, such as a test file or a linter. It can then close the loop itself: make the change, run the check, read the output, fix what broke and run the check again. You don't have to watch while it does this.